**Where does the prompt go in `ant messages create`, and what should come back if my setup is right?**

The prompt goes in `--message`, which carries the message's role and content. With Anthropic's `ant` CLI installed and authenticated, this calls the Claude Messages API:

```bash
ant messages create \
  --model claude-opus-5-6 \
  --max-tokens 1024 \
  --message '{role: user, content: "Hello, Claude"}'
```

A working setup prints the full API response object:

```json
{
  "model": "claude-opus-5-6",
  "id": "msg_01YMmR5XodC5nTqMxLZMKaq6",
  "type": "message",
  "role": "assistant",
  "content": [
    {
      "type": "text",
      "text": "Hello! How are you doing today? Is there something I can help you with?"
    }
  ],
  "stop_reason": "end_turn",
  "usage": { "input_tokens": 27, "output_tokens": 20 /*, ... */ }
}
```

The reply text sits inside `content`, while `usage` holds the token counts.